Two squads at a game studio disagree about whether the shared memory in Claude Code was once set up for everyone in the organization. Their engineering manager, Sana, would rather check a record than rely on recollection. The Claude Compliance API keeps one: `GET /v1/compliance/activities` returns `ClaudeOrganizationSettingsUpdated` activities, and an entry in `updates` with type `claude_code_team_memory_mode` records a change to the Claude Code team memory mode setting. The setting is a mode rather than a boolean. `previous_value` and `current_value` are each `"all_org_members"`, `"github_repo"`, `"off"`, `"specific_groups"`, `"unspecified"` or null.

```json
{
  "type": "claude_code_team_memory_mode",
  "previous_value": "all_org_members",
  "current_value": "specific_groups"
}
```

An entry like this one shows Sana the mode immediately before the change and the mode immediately after it.